**Q: I heard Claude Code blanks out every `ANTHROPIC_*` variable in remote MCP configs. So I can't build a server URL from `ANTHROPIC_BASE_URL`?**

You can. What Claude Code reads as empty in a remote MCP server's `url` and `headers` are credential variables, such as `ANTHROPIC_API_KEY` and `ANTHROPIC_AUTH_TOKEN`. A provider base URL still expands, so this line works:

```json
"url": "${ANTHROPIC_BASE_URL}/mcp"
```

There is one exception. If the value of `ANTHROPIC_BASE_URL` has a credential embedded in it, such as a username and password, Claude Code does not expand it toward the remote server.